**Q: I've used glossaries in other translation tools. Isn't Reversia's just find-and-replace on a word list?**

No, it works differently. In Reversia, the translation platform for Shopify stores, the glossary is a set of rules defined by the merchant, and the system injects those rules directly into Claude's prompt context at translation time. The model therefore has the rules in front of it while it translates. Anthropic's case study calls this glossary system the core of Reversia's product and contrasts it with simple find-and-replace word matching.

The case study explains why: a conventional translation engine can swap words, but Reversia needed a model that could apply brand-specific rules around tone, audience and terminology without breaking the output. Claude Sonnet 4.6 was Reversia's primary translation model at the time.